An editor of an investing newsletter receives a draft full of eleven-digit numbers with no units, no indication of which report they came from, and one value that looks guessed.

The `edgartools-sec-data` skill in the Research Desk workshop (anthropics/cwc-workshops) has reporting rules against each problem. Statement values from the `edgartools` Python package are typically raw USD, so the agent converts them to millions when reporting and labels them:

```python
value / 1e6
```

Every number must also name the filing it came from, giving the form, the fiscal period and the filing date. Finally, when a figure is missing or ambiguous in XBRL, the structured data behind the financial statements, the agent says so rather than estimating. A draft written under these rules would show labeled millions, cite its 10-K or 10-Q, and flag the gap openly.